A backend developer, Samir, has a hook that reacts after each file Claude reads. When Claude reads several files in parallel, copies of his script run at the same time, and none of them knows which other files were opened. He wants to add one note when the files all belong to the billing code.

The per-call behavior comes from the event he chose in Claude Code. `PostToolUse` fires once for each tool, so parallel tool calls make it fire concurrently. `PostToolBatch` fires exactly once and receives the full batch.

Samir's note depends on the set of tools that ran rather than on any one of them, which is the case `PostToolBatch` is meant for. He moves the logic to that event, checks the file paths across the whole batch, and returns `additionalContext`, which is injected once before the next model call.